**Why would calling Claude involve AWS STS at all? My code for Claude Platform on AWS never touches STS.**

Your code doesn't, but the Claude Platform on AWS gateway does it on your behalf. The gateway calls AWS STS as the principal that sent the request, gets a JWT, and forwards that token to Anthropic. Since the STS call runs under your identity, your identity needs permission to make it.

With a custom IAM policy, you have to allow `sts:GetWebIdentityToken` and `sts:TagGetWebIdentityToken` yourself. A principal that has administrator access, or one of the AWS managed policies `AnthropicFullAccess`, `AnthropicLimitedAccess` or `AnthropicReadOnlyAccess`, holds both actions already. Without either permission, requests fail with a 403 `permission_error` naming the denied action.